**Invariants I4 and I5 in validate-plugins**

I4 and I5 are policy invariants that the `validate-plugins` action in anthropics/claude-plugins-community applies to entries in a Claude plugin marketplace. I4 requires `source.url` or `source.repo` to match `^https://[A-Za-z0-9./_-]+$` or the `owner/repo` form. I5 requires every external source to have a 40-character lowercase hex `sha`. By default I5 is a warning, through the `warn-invariants` input. Plugin names listed in `sha-exempt` may omit `source.sha`, although malformed SHAs still fail.